**Deciding Whether Pasteapp Fits Your Setup**

The following questions sort out what the Claude marketplace listing for the Pasteapp plugin establishes.

*What will an AI tool be able to reach?* Pasteapp opens access to your Mac clipboard history and your pinboards. It does this by acting as a local MCP server bridge for Paste. If your clipboard history is not on a Mac, the plugin as described does not address your case.

*Which AI tool do you work in?* Claude Desktop and Claude Code are named as supported, and so are Cursor and Codex. The description extends the same access to other AI tools without naming them.

*Who built it, and what has Anthropic checked?* Pasteapp was made by Paste Team ApS, found at https://pasteapp.io. Its developer tier is Verified, which the marketplace defines as coming from a developer whose identity Anthropic has verified. The tier is a statement about the developer's identity.

*What tools does the listing show?* Exactly one is named: `paste_status`. The marketplace page supplies no further description of it.

A person who uses Paste on a Mac and wants Claude Code, Claude Desktop, Cursor or Codex to draw on clipboard history and pinboards matches what Pasteapp is built to do, and can add it from the "Add to Claude" link on its marketplace page.